Copying the number shown beside a Google Cloud project on the **Linked accounts** page is an easy slip when you're granting access a second time in the Verification Portal for Claude Platform. After a refresh says “Couldn’t verify access”, you identify the already linked project again through **Link account**. Leave the listed number aside at that step and enter the project ID.